Instructions that a developer keeps repeating to Claude Code are candidates for the CLAUDE.md project context file. Anthropic's guide of November 25, 2025 located the real value of that file in ongoing iteration after `/init` first generates it, with small additions building up until it mirrors the team's way of working. For capturing a repeated instruction during work, the guide pointed to the `#` key.